Keeping only the last N messages, for example with the Python expression `messages[-N:]`, discards the earliest turns of a Claude API conversation entirely. The `thinking` blocks in the surviving turns fail the preserved-thinking prefix check, since what came before them has changed. A client-side way to retain that reasoning exists only under the `compact-2026-09-04` beta, through on-demand compaction, and it requires summarizing the old turns; pure dropping is not enough. The `prefix_diff.py` diff script shows `messages[0..k] removed`, the kind is `blocks_removed`, and the pattern is `rolling_truncation`.